**The same control for coding work**

A backend developer has learned to turn Claude down for quick questions in Claude Chat and up for heavier work in Cowork. Now he uses Claude Code and wants similar control, so far relying on typing "be quick" into his prompts.

The control he knows from Chat and Cowork is the effort setting, which determines how thoroughly Claude works through a task on its own before answering. Claude Code has the same setting, with this command:

```
/effort
```

Since it is the same setting, the behavior he knows carries over. Raising effort makes Claude think longer, make more tool calls and check more of its work, while lowering it produces a quicker, more direct pass. Claude Code also has settings that control effort.